**TypeScript + Claude: package name and a minimal call?**

The Anthropic TypeScript SDK is published on npm under the scoped name `@anthropic-ai/sdk`:

```bash
npm install @anthropic-ai/sdk
```

Import `Anthropic` as the default export, construct a client with `new Anthropic()`, and await `client.messages.create` to make a Messages API request. Here it targets Claude Opus 5.6:

```typescript
import Anthropic from "@anthropic-ai/sdk";

const client = new Anthropic();
const message = await client.messages.create({
  model: "claude-opus-5-6",
  max_tokens: 1024,
  messages: [{ role: "user", content: "Hello, Claude" }]
});
console.log(message.content);
```

Watch the spelling of the token parameter: in the TypeScript SDK it is `max_tokens` with an underscore, even though camelCase is common in TypeScript code. The request is a single object containing `model`, `max_tokens` and `messages`, and the reply is read from `message.content`.